# Decision guide: keep or delete the journal before rerunning a Claude fan-out

Whether a rerun reuses old answers depends on one file. Anthropic's Python orchestration-mode example for the Claude API stores subagent results in a content-addressed journal: a local JSON file at `JOURNAL_PATH` whose keys are hashes of subagent prompts. It exists because restarting dozens of subagents from the beginning is expensive.

```python
key = hashlib.sha256(prompt.encode()).hexdigest()
cached = _load_journal().get(key)
if cached is not None:
    print(f"[journal] cache hit for {key[:12]}", file=sys.stderr)
    return cached
result = compute()
```

**The run was interrupted: keep the file.** Prompts that finished are answered from the journal, and only the subtasks that never completed are recomputed.

**The files under review have changed: delete it.** The key comes from the prompt text alone, so the exact same prompt keeps getting its recorded result until the journal is removed.

**You want duplicates inside one wave collapsed: the journal is the wrong tool.** It deduplicates across runs, not within a single fan-out wave.

**The file is missing, unreadable or holds invalid JSON: rerunning still works.** `_load_journal()` catches `OSError` and `json.JSONDecodeError` and returns an empty dictionary.

**The log shows "[journal] write failed": the current result is safe.** `journaled(prompt, compute)` logs the `OSError` and still returns what it computed.

**Many subagents finished at the same moment: no special action is needed.** The fan-out writes from many threads, so each write takes a `threading.Lock`, dumps the journal to a `.tmp` file and swaps it into place. That swap is atomic on POSIX and Windows.

```python
with _journal_lock:
    journal = _load_journal()
    journal[key] = result
    temp = f"{JOURNAL_PATH}.tmp"
    with open(temp, "w") as file:
        json.dump(journal, file)
    os.replace(temp, JOURNAL_PATH)
```